**Why old turns need no repeated marker in Claude conversation caching**

Suppose turn two of a Claude Messages API conversation ended with a cache breakpoint, and turn three is sent a few minutes later with the breakpoint on its own last block. Turn two's block is now unmarked, yet turn three still gets a cache read for it, and the read renews its lifetime, provided the gap is within 5 minutes. This works because prompt caching automatically picks the longest previously cached run of blocks. Developers therefore don't re-add `cache_control`, the field that sets a breakpoint, to blocks that carried it on past turns.